Staff at a furniture retailer tell Hannah, the help-desk lead, that their requests for help with Claude seem to be routed differently than before. She suspects another administrator changed where those requests go.

The Compliance API activity feed records that kind of change. In the results of `GET /v1/compliance/activities`, an activity of type `claude_organization_settings_updated` lists the changed settings in `updates`. An entry with type `support_contact_mode` means the organization's support contact routing mode was changed. Both `current_value` (immediately after) and `previous_value` (immediately before) take one of three strings, `"ai_support_only"`, `"human_support_restricted"` or `"unspecified"`, or are null.

```json
{
  "type": "support_contact_mode",
  "previous_value": "human_support_restricted",
  "current_value": "ai_support_only"
}
```

An entry like this one would confirm Hannah's suspicion and show her which mode was in place earlier.